**Node example for handling Zoom's endpoint validation challenge?**

The partner-built Zoom plugin in the anthropics/knowledge-work-plugins repository gives this handler in its webhook verification reference:

```javascript
const crypto = require('crypto');

app.post('/webhook', (req, res) => {
  const { event, payload } = req.body;
  
  if (event === 'endpoint.url_validation') {
    const hashForValidation = crypto
      .createHmac('sha256', WEBHOOK_SECRET_TOKEN)
      .update(payload.plainToken)
      .digest('hex');
    
    return res.json({
      plainToken: payload.plainToken,
      encryptedToken: hashForValidation
    });
  }
  
  // Handle other events...
  res.status(200).send();
});
```

The `/webhook` route first tests whether the event is `endpoint.url_validation`, the request Zoom sends at setup. If so, it hashes `payload.plainToken` with HMAC-SHA256, using `WEBHOOK_SECRET_TOKEN` (your webhook secret token) as the key, and returns JSON with `plainToken` and `encryptedToken`. Every other event falls through to `res.status(200).send()`, with a comment marking where your own handling goes.